A cache hit on the Claude API after a warm-up call depends on both requests using exactly the same context. The user's question still has to go somewhere, so it belongs in a new text block placed after the one marked with `cache_control`. The Claude Cookbook's speculative prompt caching example, written in Python, builds the real message from a deep copy of the one it warmed. Below, `large_context` is the text being cached.

```python
import copy

initial_message = {
    "role": "user",
    "content": [
        {"type": "text", "text": large_context, "cache_control": {"type": "ephemeral"}}
    ],
}
# initial_message is sent first with max_tokens=1

cached_message = copy.deepcopy(initial_message)
cached_message["content"].append(
    {"type": "text", "text": "Answer the user's question: What is the purpose of the BtShared structure?"}
)
```